Using a message thread on the Claude API, where calls after the first send only their new messages, may mean giving up a lever such as context editing or compaction. Whatever is offered as a substitute for the excluded lever changes what the model reads. Recall results from before the swap no longer settle the question, so run the recall check on the eval again.